**A prompt asks for a CSV from a URL and a new library**

Suppose a user tells Claude to have a script download a dataset from a website and install an extra package to parse it. Neither step can happen inside the sandbox, because both need an outbound network request and the container permits none. The parsing has to rely on libraries that come pre-installed. This restriction is a security property of the code execution tool in the Claude API, whose internet access is fully turned off.